**Q: I'm away from my desk a lot. I heard I can steer a Claude project from my phone. True? And will my teammates see the project?**

It's true. The redesigned Claude projects, in beta on Team and Enterprise plans as of the November 30, 2026 announcement, work on the web and in the Claude desktop and mobile apps. That means any thread, one of the parallel pieces of work inside the project, can be steered from a computer or a phone. As for teammates, a new project isn't shared with other members. Each new project also opens from both the Chat tab and the Code tab.